A multi-agent hierarchical architecture, as described in Anthropic's 2026 Agentic Coding Trends Report, puts an orchestrator agent between the developer and a group of specialist agents. The orchestrator is responsible for task decomposition, work distribution, result synthesis and quality control. Four specialists are shown: one for architecture and design, one for implementation and coding, one for testing and validation, and one for review and docs. They work in parallel, each with dedicated context, and the orchestrator synthesizes their results into integrated output.